**We still run Claude Fable 5.1. Is there a measured coding baseline I can hold newer models against?**

Yes. On Anthropic's subset of the SWE-bench Pro software engineering benchmark, Claude Fable 5.1 solved 92.3% of problems at $1.19 USD per solved task. Both numbers are counted over 478 problems, the same set used for the Claude Opus 5.5 comparisons.

Two cautions apply. The result comes from one run, made at the model's default effort on August 26, 2026, so it isn't an average. The 92.3% also can't be compared with the public SWE-bench Pro leaderboard, because the subset was selected for Anthropic's own evaluation harness. When you compare, make sure the other model's cost is per solved task as well.